**Q: I allowlisted Claude Code in our macOS security tool using the binary's hash and its full path. It worked fine until the last update, and now it's blocked again. Why does this keep happening?**

A Claude Code update can break both kinds of rule. Every release has a new file hash, so a hash rule stops matching once the binary changes. An exact-path rule can fail too, because the native installer, Homebrew, and the VS Code extension all put each version's binary at a new path.

Rewrite the rule to match on the code signature instead, which keeps matching after updates. Use Team ID `Q6L2SF6YDW` and signing identifier `com.anthropic.claude-code`. The Claude Code CLI and the binary bundled in the VS Code extension are both signed with those values on macOS.